**`sshConfigs`**

`sshConfigs` is a setting in Claude Desktop on third-party (3P) that pre-configures connections for SSH remote sessions. An SSH remote session is a Code session whose Claude Code engine runs on another machine reached over SSH, with the interface remaining in Claude Desktop. A different key, `sshHostAllowlist`, decides which hosts users can connect to, and the feature is off until hosts are allowed. Devices need Claude Desktop 1.40609.0 or later for these sessions.